Fallback credit removes the second caching charge that follows a refusal on the Claude Messages API. Prompt caches belong to individual Claude models, so a conversation cached for the first model is unknown to the fallback model. An ordinary retry therefore writes the conversation into the new model's cache, and writing costs more than reading. With the feature, which is in beta under `fallback-credit-2026-07-01`, the retry carries a token from the refusal, and the part that the first model read from its cache is charged at the read price.